Kwame is building a bookkeeping dashboard that appears inside Claude. It has its own sign-in, which sends users through OAuth, and he wants to know how to give the dashboard the same origin in every conversation.

His dashboard is an MCP App, an interface that Claude renders in a sandbox for a connector's tool call. Setting `_meta.ui.domain` on the app's resource lets conversations share one sandbox origin, and an MCP App that runs its own OAuth flow needs that. The value can't be chosen freely. It must be exactly `{hash}.claudemcpcontent.com`, where `{hash}` is the first 32 hexadecimal characters of the SHA-256 digest of the full connector URL, and Claude validates it against that URL.

The field isn't available for local stdio connectors, which have no URL to hash, so Kwame's server has to be deployed as a remote connector.